The 3-statement-model skill in Anthropic's anthropics/financial-services repository assigns green, yellow or red to leverage metrics according to fixed thresholds. Total Debt / EBITDA is green below 2.5x, yellow from 2.5x to 4.0x and red above 4.0x. Net Debt / EBITDA is green below 2.0x, yellow from 2.0x to 3.5x and red above 3.5x. Debt / Total Cap, expressed as a percentage, is green below 40%, yellow from 40% to 60% and red above 60%.